**Is the system prompt really frozen for the whole conversation on Claude Mythos 5.2? I need to tell the model about mode changes and new capabilities somehow.**

Changing `system` mid-conversation is an edit under preserved thinking, the Claude API check on Claude Mythos 5.2 that binds each `thinking` block to the prompt, tools and messages before it. You can still convey both kinds of news by appending a message. When the agent enters plan or read-only mode, send the mode's instructions as an appended message instead of swapping the prompt. When your callable tools are named in the system prompt behind one generic dispatcher tool, keep that prompt fixed and announce each addition or removal in an appended message, for example "You can now call X".